Chrome tabs can vanish, even ones showing loaded pages, when you reset a local Claude Code conversation. The reason is that Claude's tabs, together with anything else in the tab group the Claude in Chrome extension made for them, are linked to the session. They survive while one of the session's agents (a background subagent, for instance) is still running locally. A pre-existing tab chosen from the `@browser:` list in VS Code also survives, provided Claude Code is v2.1.347 or newer. Otherwise the command that closes those tabs is `/clear`.